SlickTrip is a plugin listed in the Claude marketplace for travel search and price alerts. It lets a user search flights, hotels and seats, and then alerts that user the moment a price drops. According to its marketplace listing, SlickTrip watches travel prices so the user does not have to refresh a search to learn whether a fare or hotel stay has become cheaper.